Kenji wants one of his handlers to run only for his own `/tally` command and another only when Claude Code draws the spinner. He was about to write checks at the top of each function to skip everything else.

Claude Code mods have a built-in filter for that, called a matcher. A mod is a plugin whose code registers event handlers, called hooks, by calling `on`; it needs Claude Code v2.1.287 or later. An object passed as the second argument to `on`, between the event name and the function, is the matcher:

```javascript
on('command.run', { command: 'tally' }, async () => {
  return { text: 'Tally requested' }
})

on('ui.render', { component: 'Spinner' }, async ($, e, next) => {
  return next(e)
})
```

With `{ command: 'tally' }`, the `command.run` hook runs only for `/tally`. With `{ component: 'Spinner' }`, the `ui.render` hook runs when Claude Code draws the spinner.